**Do you need to cancel a Claude subscription yourself before closing the personal account?**

If you paid Anthropic directly for your Pro, Max, or Ultra plan, no separate cancellation is needed when you close your personal Claude account from a Team or Enterprise organization account. The plan is canceled on your behalf, with a prorated refund, as part of choosing "Start fresh" under Settings > Account > Close your personal account. That option permanently closes the personal account and moves none of its work. Automatic cancellation covers direct purchases, so Google Play and Apple App Store subscribers shouldn't assume it applies to them.